**Proxy state, host name and port: what to verify first**

Is the proxy up, can the failing runner resolve its host name, and can that runner get to its port? Those are the questions to answer when a Claude Code runner's message contains `reach the self-hosted agent proxy at` and names a connection failure as the reason. Certificate or TLS handshake failures with the self-hosted Agent Proxy are a separate reason and have their own checks.